The `MessageAccumulator` class in Anthropic's PHP SDK for the Claude API (full name `Anthropic\Lib\Streaming\MessageAccumulator`) takes the events of a streamed response and produces one finished message from them. That message includes the stop reason, the token usage and the input of any tool call in parsed form. Tool input that isn't valid JSON is the exception: it comes back empty, so check it before running the tool. Because the class does this assembly, application code has no need to join deltas, the partial pieces carried by stream events.

```php
use Anthropic\Lib\Streaming\MessageAccumulator;

$accumulator = MessageAccumulator::forMessages();
foreach ($stream as $event) {
    $accumulator->accumulate($event);
}
if (!$accumulator->isComplete()) {
    throw new RuntimeException('The stream ended early');
}
$message = $accumulator->message();
```